# Troubleshooting: a self-hosted session never starts on a cloud platform

**Symptom.** You created a Claude Managed Agents (beta) session for a self-hosted environment through Claude Platform on AWS or Claude Models on Google Cloud (Anthropic managed). No error appeared, yet no tool has run.

**Why there is no error.** A self-hosted environment is a queue, and a worker is the process on your infrastructure that claims sessions from it. A session with no connected worker keeps waiting in that queue instead of failing. The environment's `workers_polling` statistic reports connected workers and should be at least 1.

**Check the kind of credential.** An environment key from the Claude Console is not valid on either cloud platform. The worker must use the platform's own credentials, and so must the calls that you make from your machine, which don't use a Claude API key there.

**On Claude Platform on AWS.** The worker has two ways to authenticate: AWS IAM with SigV4, or an API key created in the AWS Console. Inspect the IAM principal that the worker runs as for both of these:

- the `AnthropicSelfHostedEnvironmentAccess` managed policy, attached to the principal
- a policy of your own granting the AWS Security Token Service (STS) actions `sts:GetWebIdentityToken` and `sts:TagGetWebIdentityToken`

**On Claude Models on Google Cloud (Anthropic managed).** You wrote the worker yourself, so look at its poll requests. Each one should carry the `Anthropic-Worker-ID` header, with the same value every time and a value that no other worker shares. Workers that omit the header are left out of `workers_polling`, so a reading of 0 on this platform can mean that the header is missing.